**Why the second terminal knows nothing about the first**

Jamal spent an hour explaining a caching bug to Claude Code in one terminal. He opens another terminal, starts Claude Code again, and finds that the new conversation doesn't contain that discussion. He also wonders where the first exchange is recorded.

Both questions come down to sessions. A Claude Code session is a conversation tied to your current directory, and it has its own independent context window. Jamal's two terminals hold two sessions, each with a separate context window, so the hour of explanation belongs to the first one.

As for the record, Claude Code stores each session's transcript under this directory:

```
~/.claude/projects/
```

To keep working on the caching bug with that history, Jamal returns to the first session. Sessions can be resumed with `claude -c`.